**Helm returned without errors after I installed the self-hosted Claude Managed Agents server. How can I confirm the environment was really set up?**

Read the log of the job for the `default` environment. These are the install command and the check, run from the release archive's top directory:

```bash
helm install cma-server kubernetes/server/chart --namespace cma-server -f cma-server-values.yaml --wait
kubectl -n cma-server logs job/cma-server-environment-default
```

The install creates the environment `default` and stores its key in the Secret `cma-environment`. The log should be one line that starts `filled Secret cma/cma-environment`. Mind the two Kubernetes namespaces: you read the job's log in `cma-server`, while the Secret sits in `cma`, where the dispatcher and sandbox pods run.